Writing raw HTTP calls for a beekeeping co-op's hive-log agent, a developer makes a small table of requests: create the long-term notes, add entries, start a session with the notes attached. The column for the beta header is still blank.

Those notes are a memory store, a beta Claude Managed Agents feature, and the header depends on the endpoint:

- Memory store calls, such as creating a store or its memories, use `agent-memory-2026-07-22`.
- Session endpoints use `managed-agents-2026-04-01`. Attaching a memory store to a session counts as a session call.

Each memory store request carries one of these headers, not both, since sending the pair returns a `400` error. Amazon Bedrock is the exception to the split: memory store requests there also use `managed-agents-2026-04-01`, and `agent-memory-2026-07-22` must not be sent.